**Go service, no OpenTelemetry yet. Which modules for tracing Claude requests?**

*Exact paths please, including something that prints spans.*

For OpenTelemetry tracing with the Anthropic Go SDK, fetch the latest SDK first. Note the `/v2` in the module path:

```bash
go get github.com/anthropics/anthropic-sdk-go/v2@latest
```

Your service doesn't use the OpenTelemetry SDK yet, so add it along with a console exporter:

```bash
go get go.opentelemetry.io/otel/sdk go.opentelemetry.io/otel/exporters/stdout/stdouttrace
```

In that command, `go.opentelemetry.io/otel/sdk` is the OpenTelemetry SDK, and `stdouttrace` is the console exporter that prints spans. A Go application that already uses the OpenTelemetry SDK can leave the second command out and run only the first one.